**Reaching a company registry from a Claude Code on the web setup script**

A setup script for a cloud environment in Claude Code on the web may need the environment's network secrets, such as when a command works with the company's own registry. Version 2.1.353 (December 18, 2026) introduced a prefix for this purpose. Write `with-network-secrets` before the command that needs them:

```bash
with-network-secrets <command>
```